"How finance teams use Claude Cowork", Anthropic's on-demand webinar, explains where Claude Cowork fits in a finance workflow. In Anthropic's framing, Cowork handles the first-pass narrative and the supporting schedules. The stated aim of that division of labor is that the finance team's time goes to "the judgment calls that actually need a human".